The 1.7 caching factor for Claude Managed Agents compares two prices for identical requests, not two settings, since the service applies prompt caching itself. Anthropic took the recorded token counts of Claude Haiku 5.5's October 7, 2026 run and charged all input tokens at the input price, keeping output tokens unchanged. It divided that total by the cost with each session priced by itself, where a request's prior prompt counts as a cache read and its new tokens as a 5-minute cache write. The 87 requests over 100,000 tokens paid higher long context prices in both totals.